**Q: A teammate mentioned "mods" for Claude Code. I figured those were something separate from plugins and outside an admin's control. What are they?**

Mods are plugins. Specifically, a mod is a Claude Code plugin that runs JavaScript inside Claude Code, which is what distinguishes it from plugins in general. Mods are also within an administrator's reach, because an organization can turn mods off or limit them. If you manage Claude Code for a team and are deciding how plugins should be handled, you therefore have a choice for this JavaScript-running kind: switch mods off, or allow them with limits.